**Should personal data be processed with Claude?**

Keeping personal data out of what is sent for processing is the behavior that Claude's developer asks of its users. Data provided by users is one of the sources of training data that may contain personal data, and reducing the privacy impact on individuals is the goal of the safeguards around training. Among those safeguards, described for commercial products like the Anthropic API and Claude for Work, is Anthropic's encouragement that users avoid processing personal data with its products and services.